**Q: What does a reg-feed-watcher digest look like, top to bottom?**

The template used by the reg-feed-watcher skill in Anthropic's claude-for-legal regulatory-legal plugin is titled "Regulatory Feed Check — [date]". It first lists the period covered, the feeds checked and the number of items found. A Bottom line follows, giving the gaps that need action by a date and the top 3. Then come three tiers. Entries under 🔴 Always material each recommend running policy-diff against the likely affected policy. 🟡 Review-worthy is next, and 📝 FYI shows titles and links only. After the tiers, the digest gives the updated last-check timestamp and the number of NPRMs (proposed rules) with open comment decisions, pointing to `/regulatory-legal:comments` to review them.